**Q: We tag our resources with team and environment labels. Can I do something similar on a Managed Agents memory store in Bedrock, and how much can I cram in?**

Yes, use the optional `metadata` body parameter. In the Claude API beta on Amazon Bedrock, a memory store (a named container for agent memories) accepts `metadata` as a map of key-value pairs for your own use, with string values. Three limits apply: at most 16 pairs, keys up to 64 characters, and values up to 512 characters.

A body for `POST /anthropic/v1/memory_stores` could look like this:

```json
{
  "name": "User Preferences",
  "metadata": {"team": "support", "environment": "staging"}
}
```

Because values are strings, write a number in quotes, such as `"3"`. The created store returns its `metadata` in the response object.